The final-answer format of an agent was tested by Anthropic on a small agent that triages bug reports, running on an earlier Claude model. Three instructions got three runs each, with the same model and tools. A one-line answer cost $0.49 USD per run, the original two-line answer cost $0.57, and a memo with six headed sections cost $1.40. All three scored 78% to 85% correct, within run-to-run noise, so format affected cost far more than accuracy.